**Q: I noticed the browser-use-demo in claude-quickstarts has a CHANGELOG.md. Is that the release history for the whole demo?**

No, its purpose is narrower. The CHANGELOG.md in the browser-use-demo folder of the anthropics/claude-quickstarts GitHub repository is titled "Modifications to Microsoft Playwright Source". It tracks all modifications made to files derived from or inspired by Microsoft Playwright source code. The demo is a reference implementation for browser automation with Claude using Playwright. Three files appear in the log:

- `browser_use_demo/browser_tool_utils/browser_dom_script.js`
- `browser_use_demo/browser_tool_utils/browser_element_script.js`
- `browser_use_demo/tools/browser.py`

The log names an original source for each file and records dated descriptions of the changes made to it.